**Q: I need per-person numbers and also a team-wide total. I believe the report from the Operations plugin's capacity-plan skill gives both. Is that so?**

Yes, the output template of that skill, in Anthropic's knowledge-work-plugins repository, includes both views. The Current Utilization table has a row for each person or role, showing capacity, allocated and available hours per week plus a utilization percentage:

```markdown
| Person/Role | Capacity | Allocated | Available | Utilization |
|---|---|---|---|---|
| [Name/Role] | [hrs/wk] | [hrs/wk] | [hrs/wk] | [X]% |
```

The Capacity Summary then rolls things up for the whole team. It reports total capacity, currently allocated hours and available hours, each per week, and it counts how many people are overallocated, meaning above 100%.